**Getting cache reads when only new messages are sent**

A developer who switches an agent loop to sending only the newest messages might expect cache hits to follow automatically. They don't. On the Claude API, you still pick the cache breakpoints yourself by sending `cache_control`, exactly as you would when uploading the whole conversation every turn. The feature that lets you send only new messages is message threads (beta, header `message-threads-2026-08-12`), and it leaves prompt caching unchanged and in your hands.